**Q: What does Claude actually look for in my sales numbers with the content-strategy skill, and what if my shop is only a few weeks old?**

The content-strategy skill in Anthropic's Small Business plugin has Claude identify four groups. The first is your top 3–5 performers, ranked by the metric you chose. Next come the bottom 3–5 slow movers, which are candidates for holding or repositioning. Claude also picks out items trending up, meaning they gained momentum in the last 30 days, and items trending down, which are losing momentum. For a young business there is a fallback: with less than 3 months of data, the skill uses industry seasonality benchmarks for your category, such as retail, services or e-commerce.